An operations engineer at a music school is moving its video-lesson app, built on the Zoom UI Toolkit, to a new web address. One setting in the configuration holds an address, and he wonders what it is for and whether it must be filled in. That setting is `ZOOM_UI_TOOLKIT_BASE_URL`. The UI Toolkit reference in the partner-built Zoom plugin, found in Anthropic's knowledge-work-plugins repository, lists it as an optional `.env` key. It holds the app base URL used by the developer's token service, the server code that produces tokens for the browser. Its value is the origin of the deployed app, so he updates it to the new one:

```
ZOOM_UI_TOOLKIT_BASE_URL=https://lessons.example.com
```

This value is not copied from Zoom Marketplace, unlike the required `ZOOM_VIDEO_SDK_KEY` and `ZOOM_VIDEO_SDK_SECRET`, which come from the Video SDK app's App Credentials there.